**Hearing or saving raw Zoom audio as WAV**

Raw PCM audio from a Zoom meeting has no header, so both listening to it and saving it as WAV start with the flags `-f s16le -ar 32000 -ac 1`. A WAV file comes from ffmpeg:

```cmd
ffmpeg -f s16le -ar 32000 -ac 1 -i audio.pcm output.wav
```

Direct playback uses ffplay instead:

```cmd
ffplay -f s16le -ar 32000 -ac 1 audio.pcm
```

These two lines are given by zoom-meeting-sdk-windows, the skill for the Zoom Meeting SDK for Windows in the Zoom plugin of anthropics/knowledge-work-plugins.